**MCP tasks for long-running tools in Claude**

MCP tasks give an MCP server a way to accept a job and report its result later. They are meant for a tool, used in Claude, that starts work which can outlast the tool call timeout; a report export is a typical case. That timeout is 240 seconds per tool call in claude.ai and Claude Desktop and is configurable with `MCP_TOOL_TIMEOUT` in Claude Code. Server authors should also check where in Claude a connector call can become a task.